Terminal tabs in Claude Desktop's Code sessions were improved in v1.49585.0 (2026-09-08). They began to show when a command was still running and to ask before closing a tab in that state. A tab whose shell crashed or was killed stayed open with a Restart option, where it had previously closed silently and taken its output with it.